**Off** is the value of the **Publishing** setting that stops a Claude organization from accepting plugins from its members. An Owner chooses this setting on a Team or Enterprise plan. While it is **Off**, the **Publish to org** button, which normally sends a plugin to the organization's library, doesn't appear on a member's plugin.